Rule R2 of the `k12-lesson-differentiation` skill's social studies reference, which protects the scope of the standard, lists three common failure modes in work for below-level students. The first is replacing a corroboration task, in which students compare two sources, with a single-source task. The second is removing the essential question. The third is replacing argumentation with identification. The skill is published by Anthropic in anthropics/k12-teacher-skills.